**Where the essential question is stored**

A tiered social studies lesson keeps its essential question, or compelling question, across the Below, At and Above groups. Claude for Teachers includes a skill for this kind of tiering, `k12-lesson-differentiation`, whose files are in the anthropics/k12-teacher-skills repository on GitHub. Under that skill's social studies mapping, the question is written into `differentiation.json` beneath the following key:

```
shared.anchor_task
```